**What would a quotes-first prompt for Claude look like for checking a privacy policy against GDPR and CCPA? And what happens if the policy says nothing relevant?**

Use two numbered steps, and give Claude a fixed phrase for the empty case:

```text
As our Data Protection Officer, review this updated privacy policy for GDPR and CCPA compliance.
<policy>
{{POLICY}}
</policy>

1. Extract exact quotes from the policy that are most relevant to GDPR and CCPA compliance. If you can't find relevant quotes, state "No relevant quotes found."

2. Use the quotes to analyze the compliance of these policy sections, referencing the quotes by number. Only base your analysis on the extracted quotes.
```

Step 1 collects exact wording, or reports that none exists. Step 2 confines the analysis to those quotes and refers to each by number. This grounding reduces hallucinations (false or context-contradicting output) but doesn't eliminate them, so validate the findings before acting on them.